**Just checking: AIKKA runs only on Claude now, correct? Which model?**

Correct, as of the Claude case study on Pacific Community Ventures (PCV). After running the same voice transcripts through several AI providers and comparing how each categorized the answers, PCV moved to Claude exclusively. AIKKA, the lender's smartphone voice survey tool, runs on Claude Opus, accessed through the API. The surveys themselves are conducted among small business owners and their workers as part of PCV's national program called the Good Jobs Community of Practice.